Extra values for the `anthropic-beta` header can be set on a single Workspace listing in the Anthropic Terraform provider. The place for them is the `betas` argument, an optional list of strings, on the `anthropic_beta_workspaces` data source. The provider has a `betas` setting too, and the two combine: whatever the data source lists goes out on top of the provider's values.

```hcl
data "anthropic_beta_workspaces" "all" {
  betas = ["efs-2026-10-01"]
}
```